# Questions and Answers on Running `/policy-diff`

**When does this skill apply?**
The `/policy-diff` skill of the regulatory-legal plugin, in anthropics/claude-for-legal on GitHub, is for use after a regulation changes. A user might say "gap analysis", "which policy does this affect" or "diff this reg against our policies", or the reg-feed-watcher skill might hand over a material item.

**What input does it take?**
Give it a regulation's name, or paste the regulation's text or a summary.

**Where does it find the policies, and what comes back?**
Claude is told to read the index of policies, locations and owners in `~/.claude/plugins/config/claude-for-legal/regulatory-legal/CLAUDE.md`. It pulls requirements out of the regulation, matches them to those policies, and returns a per-requirement gap analysis naming the policy to update.

**Must an in-house user pick a matter?**
Not by default. In `## Matter workspaces` in the practice-level CLAUDE.md, `Enabled` defaults to `✗` for in-house users, and the skill then relies on practice-level context. If workspaces are enabled and none is active, Claude asks which matter applies. The user says `practice-level` or runs:

```
/regulatory-legal:matter-workspace switch <slug>
```

**What changes once a matter is active?**
Claude loads that matter's `matter.md` for its context and overrides, and outputs go to `~/.claude/plugins/config/claude-for-legal/regulatory-legal/matters/<matter-slug>/`. Reading another matter's files is barred unless `Cross-matter context` is `on`.

**How can a reader tell where a citation came from?**
Citations, cross-references and policy excerpts are each tagged: `[<regulator or research tool>]` for a primary source, policy library or MCP, otherwise `[web search — verify]`, `[model knowledge — verify]` or `[user provided]`. The tags must never be stripped or collapsed, and `verify` items deserve the first check because their fabrication risk is higher.